**Q: I want to tell Claude Code what to focus on when it summarizes from the rewind menu, but pressing the option's number just runs it. What am I missing?**

The number key is the immediate route: it starts the summary at once with no instructions. To steer the summary, navigate differently after opening the menu with `/rewind` and selecting a prompt:

1. Use the arrow keys to highlight a **Summarize** option, either **Summarize from here** or **Summarize up to here**.
2. Type your instructions where the row shows **add context (optional)**.
3. Press `Enter`.

Claude Code then uses what you typed to guide the focus of the summary.